Kenji is building a note-taking bot for his sales team's Zoom calls. His app already authenticates to Zoom's Meeting SDK, but he also needs Zoom to recognize the bot as a particular Zoom user.

The credential for that is the ZAK token, short for Zoom Access Key. The bot authentication reference in the Zoom plugin, published in Anthropic's knowledge-work-plugins repository, describes it as a short-lived credential that proves a bot or app is authenticated as a specific Zoom user. It is separate from the JWT signature, which authenticates the application itself.

A ZAK token is generated through the Zoom REST API. Its TTL (time to live) is configurable and is typically 1-2 hours. The reference's example request sets it with `ttl=7200`:

```bash
curl -X GET "https://api.zoom.us/v2/users/me/token?type=zak&ttl=7200" \
  -H "Authorization: Bearer {access_token}"
```